**Let Claude use the built-in browser**

**Let Claude use the built-in browser** is an on/off setting for Claude Desktop's Code tab, where the Browser pane is used for previewing apps. The switch is found in the app's settings, under **Settings > Code** or **Settings > Claude Code**. Other browser options, namely **Keep cookies** and **Clear browsing data**, are located in the Browser pane's **⋯** menu instead.